The per-case wall-clock ceiling in a Claude app eval runner is a limit on total time for one test case, and its reach is limited. When it fires, it reclaims the concurrency slot and stops further retries. It cannot abort the underlying request, which means the timed-out call may keep running in the background after the runner has moved on.